Each morning, a data team supervisor finds more AI agent output than her analysts can review. She also worries that they are losing practice at work they care about.

Anthropic's article "Building effective human-agent teams" notes two approaches. Some people have agents on their team whose sole role is deciding how to batch and elevate only the most important communication for human team members. Others set guardrails around how much work agents should do per day, so that humans are able to engage meaningfully with the work. According to the article, such guardrails ensure that humans maintain skills that are important to them and that the number of items requiring human review stays sustainable. The supervisor could dedicate one agent to filtering messages for her analysts, or set a daily limit on agent work.